`deleteUnassignedPhoneNumbers` and `updateSiteForUnassignedPhoneNumbers` are the two Zoom Phone API operations that deal with unassigned phone numbers. The first sends DELETE to the numbers collection and deletes unassigned numbers. The second sends PATCH to a path containing a `siteId` and updates that site's unassigned numbers. Both sit under the Phone Numbers tag in the Phone reference of the Zoom plugin in Anthropic's knowledge-work-plugins repository.

```
DELETE /phone/numbers
PATCH  /phone/numbers/sites/{siteId}
```